# How Claude Code 2.1.326 changed the start of a session in auto mode

Auto mode is a Claude Code permission mode in which a safety check judges actions. Version 2.1.326, released on November 16, 2026, changed which sessions begin in it and how its decisions are configured.

**Starting mode.** Terminal and VS Code sessions with no mode set began opening in auto mode, not Manual mode, when the organization's policy hadn't loaded. That default could be replaced shortly afterward. A session that started in auto by default took the server-managed `defaultMode` once settings loaded. It went to Manual if settings failed with no stored copy and policy either failed or required Manual.

**HIPAA configuration.** In organizations with the Claude Code + Cowork HIPAA configuration, terminal and VS Code sessions also started in auto mode by default, with `disableAutoMode` as the off switch. On a direct Anthropic API connection, the server-side classifier began checking these organizations' auto mode actions, matching the treatment of other organizations.

**Allow rules.** Auto mode stopped honoring some wildcard shell allow rules, for example those that name no program or that start with `$HOME`, and left those commands to the safety check. Wildcard allow rules whose program is a Windows backslash path came under auto mode's judgment as well, so such calls could be blocked. Exact rules kept their allow.

**Environment list.** A managed `autoMode.environment` list that omits `"$defaults"` was changed to replace every built-in entry in Claude Desktop and Agent SDK apps too. An administrator who wants to avoid losing them adds `"$defaults"` to the list or copies in the sensitive-target entries.